Fourteen models with available status in two APIs, and no Mythos among them: that is one platform's support for reasoning between tool calls. Its Messages API and Managed Agents give interleaved thinking to the same Fable, Opus, Sonnet and Haiku versions that the Claude API does, including Claude Fable 5.2 and Claude Opus 5.6. Two older models, Claude Haiku 4.5 and Claude Opus 4.5, are confined to a Messages API beta tied to extended thinking, which is deprecated. The platform is Claude Platform on AWS.